**Q: I backtest strategies and need volatility and correlation both over a moving window and over a set period. Am I right that Alpha Vantage's server for Claude handles both?**

Yes, it handles both. The Alpha Vantage MCP Server provides rolling and fixed-window analytics for volatility, correlation and performance metrics. A rolling window moves along the data, and a fixed window covers one set period. The server has a tool named for each: `ANALYTICS_SLIDING_WINDOW` and `ANALYTICS_FIXED_WINDOW`. Its Claude marketplace listing presents these analytics, together with the server's 50+ technical indicators, as "ideal for backtesting and building trading strategies."